**Q: I put `inferenceGatewayAutoModeServerChecks` in `gateway.yaml` to switch off the provider's Auto mode check, and now our Claude apps gateway won't boot. Isn't that the right key?**

Not for that file. Claude Desktop v6.28899.2 (2026-11-19) changed Auto mode in third-party deployments where a Claude apps gateway serves the settings: sessions there used the provider's safety check. Adding `inferenceGatewayAutoModeServerChecks` to `gateway.yaml` stopped the gateway from starting, so take the key out.

To avoid the provider's check in this setup, set `autoModeEnabled` to `false` in each policy. That setting does more than skip the check, because it turns Auto mode off entirely for the people those policies cover.